**I removed a custom tool from `tools` after its async call completed, and now every request fails. I deleted the late result too. Why is it still broken?**

The call's running result is still in `messages`, and it needs the tool's definition as well. On the Claude Messages API, a call with a running result (`status: "running"`) requires its tool to be defined as a custom tool for as long as that result stays in the history, whether or not the call has ended. Without the definition you get the 400 error `only when the call's tool is a custom tool that the request defines`.

Deleting only the late result therefore changes nothing. Restore the tool's definition and keep sending it in each later request.